Telling Claude what a JSON schema represents, for instance that it models one line of an invoice, depends on where the sentence goes when the request travels through the OpenAI SDK compatibility layer for the Claude API. It belongs within the schema itself, as a `description` inside `schema`. The similarly named field directly under `json_schema` is disregarded by the layer, so nothing is gained by filling in `response_format.json_schema.description`.